**My email is connected to Claude, and it offered to grab a login code for me. I assumed that's just as private as typing the code in. Is it?**

It isn't. In the Claude Desktop built-in browser, Claude can find a one-time sign-in code in connected apps such as email and offer it for your approval. You select **Fill in** to use it or **Type it instead** to enter it yourself. Claude sees any code that it finds, and that code stays in the chat. A code you type into the secure sign-in form is different, since the form is designed to keep it out of the chat.

Check the site named on the form, and approve only codes you requested. Some organizations don't have sign-in codes at all. On Team and Enterprise plans, an owner controls whether Claude can find codes.